`GET /rest/api/3/project/search` is the Jira Cloud REST API endpoint for a paged list of projects. As documented in the jira-api skill of Anthropic's claude-tag-plugins repository, it accepts the parameters `query`, `typeKey`, `categoryId`, `orderBy`, `expand` and `status`. The `status` parameter takes one of three values: `live`, `archived` or `deleted`. The response object has five fields, shown below the request.

```
GET /rest/api/3/project/search?status=archived

{values,startAt,maxResults,total,isLast}
```